On a train with only her iPhone, a nursing student wants to find last month's pharmacology chat and give it a title she'll recognize before exams. It isn't showing in the side menu, and she assumes she needs a computer.

Claude for iOS, listed on the App Store as Claude by Anthropic, handles this on consumer plans such as Claude Free and Claude Pro. She opens her chat list, and because the conversation isn't in the side menu, she taps "View all" or "Show more." Once she spots it, she touches and holds the conversation, and taps "Rename."

The same touch-and-hold gesture removes an individual conversation. For a chat she no longer needs, she taps "Delete" instead, and the app asks her to tap "Delete" again in a confirmation prompt.